`Resize()` is the `ICustomizedVideoContainer` method that a Zoom Meeting SDK Custom UI app must call whenever its window changes size. The Zoom plugin's Windows example in anthropics/knowledge-work-plugins warns that otherwise the D3D surface won't match the window. Its `LayoutVideoElements()` function, written to respond to `onLayoutNotification` and `WM_SIZE`, passes the window's client rectangle to the container.

```cpp
RECT clientRect;
::GetClientRect(hMyWindow, &clientRect);
pVideoContainer->Resize(clientRect);
```